A data engineer lets Claude Code work through a long cleanup with few interruptions. She remembers runs in which an action was simply turned down because the check that vets it couldn't run. After updating, she is asked for a decision instead and wonders whether a setting broke.

Nothing broke. She is using auto mode, the Claude Code mode that relies on a safety check. Claude Code 2.1.339 (December 7, 2026) changed auto mode to ask you in more cases, instead of refusing, when that safety check can't run. The change covered two kinds of decisions: actions, and new hosts that sandboxed commands try to reach.

So when a sandboxed command contacts a host for the first time and the check is unavailable, she may get a question to answer. The release said "more cases", not all cases, so a refusal can still happen.